To confine the sandboxes of a self-hosted Claude Managed Agents deployment to a fixed set of internet hosts, send their traffic through a proxy that connects only to the names in the server's `egress.allowed_hostnames` list. Once that proxy is on, sandboxes have no other path to the internet. It is already included in the release archive, though a default install leaves it off. This proxy is the egress gateway, `cma-egress`.